For each rooftop quote that an agent is asked to prepare, a solar installer's back office generates its own tracking number and stamps the local clock time. The developer wonders whether the platform hands back anything to record alongside them.

It does. With Claude Managed Agents (beta header `managed-agents-2026-04-01`), the task goes out as a `user.define_outcome` event. The `description` field states what to produce, and the required `rubric` says how it is graded:

```json
{
  "type": "user.define_outcome",
  "description": "Build a rooftop solar quote in .xlsx",
  "rubric": { "type": "file", "file_id": "file_01..." },
  "max_iterations": 5
}
```

The event is then echoed back with two additions, `outcome_id` and `processed_at`. Neither appears in the event above, since they arrive on the echoed copy. The installer's code can read both from the echo and store them on the quote's record.